**If I copy my login's token into `ANTHROPIC_AUTH_TOKEN`, does Terraform treat it as some separate credential type with different permissions?**

It doesn't. For deciding which resources the Anthropic Terraform provider can manage on the Claude API, a token in `ANTHROPIC_AUTH_TOKEN`, or in the provider block's `auth_token` argument, counts as the credential that it came from. A token taken from a login follows the rules for logins, and one taken from a federation profile follows the rules for federation profiles.

A token obtained through the federation environment variables counts as a federation profile. It therefore needs a rule with `workspace:developer` for Claude Managed Agents resources, or a rule with `org:admin` for organization resources such as workspaces and service accounts.